Claude Code may read a path you marked for approval without ever prompting. That happens when Claude uses its file tools, when a command runs outside the sandbox, or when an applied `allowRead` entry at or within the path permits the read. Linux and WSL2 add one more case: the folder the session started in, or an added working directory, remains readable when located at or inside that path. These are exceptions to `sandbox.filesystem.ask`, which needs v2.1.354 or later.